**Q: How do drags work in Claude's computer use tool? Some of mine are more than just "from here to there."**

`computer_toolset_20260801` offers two routes. The simple one is the `left_click_drag` member: press at `start_coordinate`, drag to `coordinate`, release. It also accepts optional modifier keys in `text`.

```json
{
  "type": "tool_use",
  "id": "toolu_01Ed6j9VnA3yPw5rB8cQ2gSe",
  "name": "left_click_drag",
  "toolset_name": "computer",
  "input": {
    "start_coordinate": [200, 300],
    "coordinate": [600, 300]
  }
}
```

For drags that this member can't express, there are `left_mouse_down` and `left_mouse_up`. Both take an empty input (`{}`) and press or release the left button wherever the cursor currently sits. Because neither accepts a position, `mouse_move` has to place the cursor first.